# Managed Agents support in the Anthropic Python SDK, versions 1.5.0 to 1.14.0

Between September and mid-October 2026, the Anthropic Python SDK extended its coverage of Managed Agents in several areas. Knowing the release behind each addition tells a developer the lowest version that offers it.

Permissions and repositories came first. Version 1.5.0 (2026-09-10) added auto mode tool permissions for Managed Agents. It also allowed a Managed Agents session to mount a public GitHub repository without an `authorization_token`, an exception that was stated for public repositories only.

Reporting on how sessions stop or fail improved in version 1.10.0 (2026-09-30). Session idle events gained a refusal stop reason and `stop_details`, and session errors gained repository error types. That release also changed the MCP tunnels beta: the Tunnel object received a read-only `transport` object, and the create response began returning the one-time relay `token`.

Web fetch support arrived in three steps, and only the last was listed specifically for Managed Agents. The `content_too_large` error code for the `web_fetch` tool came in 1.5.0, and `url_sources` was added to the web fetch tool in 1.6.0 (2026-09-15). The Managed Agents `web_fetch` tool config received `url_sources` later, in 1.12.0 (2026-10-07).

Version 1.13.0 (2026-10-09) brought workflows, multiagent configuration and thread status filtering to Managed Agents. Its other feature was a set of types for the Chat and Cowork unified analytics metrics.

Five days later, version 1.14.0 (2026-10-14) added `execution_identity` to Managed Agents agents. The other API additions in that release were administrative: telemetry destinations in the Admin API, a test endpoint for telemetry destinations, and the `organization_type_not_supported` error on spend limit lists.